**Update Compliance Settings (Claude API)**

Update Compliance Settings is the Claude API operation that changes your organization's Compliance Settings. It is a POST request to `/v1/organizations/compliance_settings`:

```
POST /v1/organizations/compliance_settings
```

That path is shared with the retrieval operation, Get Compliance Settings. The HTTP method tells the two apart: POST updates the organization's settings, and GET retrieves them.